A launch checklist for a flight-delay rebooking assistant has three open questions about Claude Fable 5.2. Can peak-day traffic be given priority? Will schema-shaped itineraries work in the airline's existing CMEK organization? Will the new service compete for capacity with a baggage bot that runs on Claude Fable 5.1?

The first answer is no, because Claude Fable 5.2 has no Priority Tier. The second is also no: structured outputs are not available for Claude Fable 5.2 in a CMEK organization, so the itinerary step cannot rely on that feature there.

The third answer is good news. Claude Fable 5.2 has its own rate limit, separate from the pool that Claude Fable 5.1 and Claude Fable 5 share. Requests to `claude-fable-5-2` do not draw down what the baggage bot uses.